Every request from a genealogy research helper moves the most recently used tool to the front of the list, so census lookup leads one turn and ship-manifest search leads the next. A reviewer asks whether this shuffle discards what Claude Fable 5.1 reasoned in earlier turns, and proposes a sorting layer to be safe.

Preserved thinking does not need that layer. When a `thinking` block is replayed, the Claude API's prefix check verifies that the conversation before it is unchanged, and reordering tools is fine under that check.

The safety covers order only. Each tool's name, description and `input_schema` must stay the same from turn to turn. If the shuffling code also edited a description, the result would be `prefix_binding_mismatch` with `pattern=tool_schema_changed`; if it dropped a rarely used plain tool, the pattern would be `tool_set_changed`.